A 3D printing service keeps its slicer plugins in the GitHub organization `acme-labs`, one repository per printer model. Whenever a printer joins the fleet, a developer edits Claude's Slack access by hand, and new repositories are often forgotten.

A wildcard entry in a Claude Tag Bundle removes that chore. A Bundle lists the repositories Claude may use wherever it is attached in Slack, and Claude reaches them through its GitHub App, installed in a connected GitHub organization. An `owner/*` entry covers every repository the App reaches in that organization, including ones it reaches later:

```json
"repositories": ["acme-labs/*"]
```

The installation sets the boundary. It determines which repositories the GitHub App reaches, so a new plugin repository falls under `acme-labs/*` once the App reaches it. Setting the entry from code uses the Claude Tag API, in beta for Claude Enterprise organizations only (header `experimental-claude-tag-2026-10-21`).